Gwen deployed an MDM profile for Claude Desktop across a school district's staff laptops, relaunched the app, and still sees the link for signing in with a Claude API account. She isn't sure that her profile controls the configuration at all.

There is a quick test. On one of the laptops, she opens the in-app configuration window through **Developer > Configure Third-Party Inference…**. A read-only window means that the profile manages that device's configuration. A window she can still edit means that it doesn't, which happens, for example, when the profile sets nothing but app-behavior keys.

The result matters because Claude Desktop withholds the Claude API account sign-in on devices where a profile manages the configuration. Profiles take effect at the app's next launch, so she tests after relaunching.